`display_name` and `metadata` are the arguments passed when creating a Claude Managed Agents (beta) vault, the set of credentials tied to one end user. In the Python SDK, with `client` as the SDK client:

```python
vault = client.beta.vaults.create(
    display_name="Alice",
    metadata={"external_user_id": "usr_abc123"},
)
print(vault.id)  # "vlt_01ABC..."
```

`metadata` is optional and helps map the vault back to your own user records. Vaults are workspace-scoped, so any API key with workspace access can reference this one at session creation. Access is revoked by deleting the vault or the credential.